**I switched Claude Tag off on the top-level Slack page, but it's still replying in one workspace. Shouldn't the top switch kill everything?**

Not always. Claude Tag's settings are arranged in scopes: the Slack page at the root, then workspaces, then channels. Turning off a scope's enable switch stops Claude Tag there, but a workspace or channel that has its own On setting keeps running even when the scope above it is off. A likely cause on the Enterprise plan is setup itself: launching Claude Tag setup for a single workspace turns that workspace's own switch on. To stop it, open the workspace's page and turn off `Enable Claude Tag in this workspace`, and check any channels that were switched on individually.